A graduate student keeps a notebook server on her laptop listening on all interfaces while a sandboxed script runs beside it. She knows loopback is blocked, but wonders whether a permitted website name could resolve to her laptop's Wi-Fi address and reach the notebook that way. In Anthropic Sandbox Runtime (srt), the resolved-address check, which filters the addresses an allowed hostname resolves to before the proxy dials it, denies every address currently assigned to one of the host's own network interfaces. The reason is that a service bound to `0.0.0.0` answers on the LAN or global address exactly as it does on loopback. The same denied set also takes in every IP literal listed in `network.deniedDomains`, honouring its `:port` if it has one, and anything listed in `network.deniedResolvedAddresses`.